Flai Google is a plugin in the Claude marketplace for analyzing data from Google Analytics and Google Ads. Its developer is FlaiData, and the listing describes it as free and open source. The marketplace files it under two categories, Marketing and APIs. The one-line summary on the listing reads: "Free, open-source Google Analytics and Google Ads analysis."